**MCP tool definitions have both `title` and `description`. Aren't those redundant?**

They do different jobs in a Model Context Protocol (MCP) tool definition. The `title` is a human-readable display name, something a client can show to its users. The `description` is the detailed explanation: it says what the tool does and when it should be used. These three fields from a weather tool in a `tools/list` response show the split:

```json
{
  "name": "weather_current",
  "title": "Weather Information",
  "description": "Get current weather information for any location worldwide"
}
```

"Weather Information" is the label a person sees, and the sentence below it explains the tool's purpose. Neither is the identifier used for execution, which is `name`.